Aiko is a student with one weekend to finish a class project that logs Zoom meetings. She can receive the events in two ways and wants to know which one takes less work to get running.

The WebSockets skill in the partner-built Zoom plugin for Claude, kept in Anthropic's knowledge-work-plugins repository, compares setup directly. It rates Zoom WebSockets, a persistent connection from an app to Zoom, as more complex to set up, because they need an access token and a connection. It rates Zoom webhooks, one-time HTTP POSTs from Zoom, as simpler, because they need just an endpoint URL. With WebSockets, Aiko would first obtain a token and then open the socket in code. With webhooks, her setup comes down to the endpoint URL, so on setup effort the skill's comparison favors webhooks.